**Discord plugin for Claude Code: any way to freeze the access config at startup?**

Set `DISCORD_ACCESS_MODE=static`. Normally the plugin's server re-reads `~/.claude/channels/discord/access.json` on every inbound message. Static mode pins the configuration to the contents that were on disk at boot.

One feature is lost in exchange. Pairing, the flow in which an unknown DM sender gets a 6-character code that you approve with `/discord:access pair <code>`, is unavailable in static mode, because it requires writes at runtime. Pairing is the plugin's default DM policy, so keep that limit in mind before you switch.